**Three response types collapsed into one**

Andre wrote a small internal catalog in C# that creates, fetches and lists his company's Skills on Claude Platform. He kept three mapping functions, one for each response type, and after an upgrade none of the three types compiled.

Version 12.44.0 (2026-08-27) of the Anthropic C# SDK replaced them in the beta Skills service. `client.Beta.Skills.Create()`, `Retrieve()` and `List()` switched to the Skill object `Anthropic.Models.Beta.Skills.BetaSkill`, which replaced `SkillCreateResponse`, `SkillRetrieveResponse` and `SkillListResponse`. Andre can write one mapping function that takes `BetaSkill`.

Skill versions changed in the same way: `BetaSkillVersion` and `BetaDeletedSkillVersion` replaced the `Version*Response` types. The namespace matters here. The name `BetaSkill` previously belonged to the container skill reference in `Anthropic.Models.Beta.Messages`, which that release renamed `BetaContainerSkill`.